Ingredient lists for hundreds of dog foods feed a pet-nutrition comparison site, and the developer wants a low-cost helper to fetch them for the site's lead agent.

In Claude Managed Agents (beta), that helper is a worker agent listed in the lead's roster, the agents it may delegate to. The worker belongs on a smaller current-generation model. Claude Haiku 5.5 is the default choice, and Claude Sonnet 5.6 fits when the delegated work needs more judgment, such as weighing contradictory product claims. The worker gets a narrow `system` prompt and only the tools it needs. With the Python SDK:

```python
worker = client.beta.agents.create(
    name="Label reader",
    model="claude-haiku-5-5",
    system="Find the ingredient list for the one product you are given. Report it with a source URL.",
    tools=[{
        "type": "agent_toolset_20260401",
        "default_config": {"enabled": False, "permission_policy": {"type": "auto"}},
        "configs": [{"name": n, "enabled": True} for n in ("web_fetch", "web_search")],
    }],
)
```

Here the toolset starts disabled, and just the two web tools are switched on.